**Question:** New to this. In a trace from our Managed Agents self-hosted sandbox I see a span called `anthropic.environment.work`. What is it, and who creates it?

**Answer:** The Anthropic SDK creates it. In a self-hosted sandbox, tools execute in your own sandbox, so their OpenTelemetry spans are emitted by the SDK and not by the Claude API. The environment worker in the Python, TypeScript, and Go SDKs produces one span per tool it executes and one per request it sends, then collects them under a single `anthropic.environment.work` span for each work item. One more piece of nesting to expect: when the worker submits a tool result, the API span for that request appears as a child of the matching SDK span.